**Q: I came across something called "design-system" in one of Anthropic's plugins. What is it for, and when would I use it?**

It is a skill in the Design plugin, which Anthropic publishes in its knowledge-work-plugins GitHub repository. The design-system skill audits, documents or extends a design system. Its description names three situations that call for it. The first is checking for naming inconsistencies or hardcoded values across components. The second is writing documentation for a component's variants, states and accessibility notes. The third is designing a new pattern that fits the existing system. The Design plugin is primarily designed for Cowork, Anthropic's agentic desktop application, though it also works in Claude Code, and you invoke this skill with the `/design-system` slash command.